**When to use `system.message` in Claude Managed Agents**

The `system.message` event in Claude Managed Agents (beta) updates an agent's system-level guidance after a session is already underway. Typical uses include switching the agent to a different persona, revising the constraints it works under, and supplying context that your application fetched at runtime. The event requires a model that supports mid-conversation system messages, and its context holds for the accompanying turn and later ones.